**Compliance API Activity Feed entries for project tags**

The Compliance API Activity Feed of an organization gains one activity for each Claude Admin API project tag request (beta) that changes something. The activity's `type` depends on the change:

```text
claude_project_tag_key_values_updated   a value was added
claude_project_tags_updated             tags were set or removed
```

There is a gap to know about: a request that made its change but returned a `503` error might leave no activity in the feed.